Hooks and servers from a plugin stored in a skills folder could stop after the update to Claude Desktop v6.28899.2, dated 2026-11-19, while plain skills kept loading. `/plugin-authoring` became unavailable at the same time. Many sessions gave no warning, since only a local session with such a folder and no launcher showed a notice. The cause in third-party (3P) deployments was a breaking change: those plugins usually didn't load when `userPluginMarketplacesEnabled` was off.